Authorization request parameters for signing in with Claude (beta) travel in one of two places: the query string of a standard authorization request, or the body of a pushed authorization request. Among them, `scope` is mandatory and names at least one sign-in scope. A typical value is:

```
openid email
```

The app gets an ID token only if `openid` is part of that value.